The `/investigation-summary` skill in Anthropic's `employment-legal` plugin (Employment Counsel, in the claude-for-legal repository) drafts three versions of a summary from a privileged investigation memo, and the versions differ in depth. An HR summary contains no privilege analysis. A leadership summary is high-level. An outside counsel briefing includes full context. The audience argument that the user supplies determines which of the three the skill drafts.